Turning off **Enforce verdicts** is the lighter of two ways to stop Inference hooks in Claude Enterprise. All checks end within about a minute, and nothing further is sent to your AI security server. Requests that are already in flight finish under the old setting. Because the Inference hooks settings page remains open to you, this option suits a pause in enforcement during work on the server.